The example GitHub Actions workflow for `ant apply`, the `ant` CLI command that creates Claude API resources from files, has a prerequisite: `claude-lock.json` must already be committed. That lockfile records the ID of each resource created from a file, and the workflow's last step commits changes only to a lockfile Git is tracking. Run the first apply locally from the repository root, commit the lockfile it writes, and turn the workflow on afterward.